A gardening advice app works on the developer's laptop and fails in the staging environment with a 400 `invalid_request_error`:

```text
fallbacks: Extra inputs are not permitted
```

The `fallbacks` field belongs to server-side fallback, the beta feature that retries a refused request on another model. This error has two possible causes.

One is that the request carries no accepted `server-side-fallback` beta. If staging leaves the beta header out, sending `server-side-fallback-2026-07-01` solves it.

The other is that the platform receiving the request doesn't take the field. Server-side fallback is available in beta on the Claude API and on Claude Models on Google Cloud (Anthropic managed). If staging calls a platform that doesn't take `fallbacks`, the developer uses client-side fallback there, which means that the app retries the refused request itself.